Anyone handed a Claude Enterprise audit key may be able to see what members wrote in their chats. With the Compliance API enabled for the organization, such a key also reads members' files, their projects and artifacts, and session transcripts. A primary owner grants this access by selecting `read:org_audit` on an Enterprise Admin API key, even though that scope is read-only and modifies nothing.